**Getting Claude Code to explain its reasons for a change**

A developer who wants to understand why Claude changed the code, and not only see the edit, can configure Claude Code to teach. This turns a coding session into a chance to learn. The setting involved is the output style: open `/config` and enable the style named "Explanatory" or the one named "Learning".